**Our laptops already have Claude Code managed settings with a hook in them. If I push `hooks` from the Enterprise Admin Console too, does the console version overwrite the laptop's?**

No. In Claude Code in the terminal and in VS Code, the hooks from the computer's managed settings and the hooks from the Enterprise Admin Console both run. Neither set replaces the other, so expect both programs to run for any tool call that both of them match. Hooks are commands that run on the developer's computer at events such as `PreToolUse`. The console's hooks need Claude Code 2.1.336 or later, and the computer must accept your organization's commands. If the computer's managed settings don't name your organization, Claude Code in the terminal and in VS Code ignores your console completely.